A support lead types "@Claude think about how our onboarding could feel better" in a Slack channel. A long report comes back, nobody can say whether the job is over, and the thread sits open for a week.

The trouble is in the request. In Claude Tag, the way of working with Claude from Slack, a thread closes when someone can confirm that the work is done. Claude can close it when an objective check passes, and the requester can close it by approving a result or choosing between options. "Feel better" offers no verifiable end condition, so no one can close the thread.

A request like this should be reframed as a question instead of a task:

```text
@Claude which onboarding steps come up most often in this channel's complaints?
```